**Code review: Claude Code staging deployment step**

The project defines three HTTP MCP servers (`deploy-dev`, `deploy-staging`, `deploy-prod`), each offering `release`, `status` and `rollback`. The submitted step:

```yaml
- name: Release to staging
  env:
    ANTHROPIC_API_KEY: ${{ secrets.ANTHROPIC_API_KEY }}
    DEPLOY_STAGING_TOKEN: ${{ secrets.DEPLOY_STAGING_TOKEN }}
    DEPLOY_PROD_TOKEN: ${{ secrets.DEPLOY_PROD_TOKEN }}
  run: >
    claude -p "Release version ${{ github.sha }} of the claims portal to staging,
    then call status. If the 5xx rate on any endpoint is over 1%, roll back."
    --allowedTools "mcp__deploy-staging__release,mcp__deploy-staging__status,mcp__deploy-staging__rollback"
```

**Remove `DEPLOY_PROD_TOKEN`.** Agent jobs belong in containers under a network policy, with short-lived scoped tokens and no production credentials by default. A staging job should carry `ANTHROPIC_API_KEY` and the staging token only. The dev and production servers then see no valid token and turn the job away.

**Append `--permission-mode dontAsk`.** In that mode Claude Code denies any call that would otherwise prompt. A deployment tool outside the list is refused, and the job never sits waiting for an answer. Note that `dontAsk` still runs a call that a PreToolUse hook approves.

**The `--allowedTools` value is correct.** It pre-approves the staging server's three tools and no others.

**On the suggestion to merge the three servers into one.** Please keep them separate. An allow rule for an MCP tool identifies the server and the tool and does not look at the tool's arguments, so a single server that took the environment as an argument would leave the allowlist unable to tell staging from production. One server per environment is what keeps the agent's deployment powers a real allowlist rather than a credentialed shell script.